**Q: I haven't connected any email tool or CRM, so I figure the email-sequence skill in Anthropic's Marketing plugin won't be of use yet. True?**

Not true: the skill covers that case. With no tools connected, `email-sequence` tells Claude to deliver all email content in copy-paste-ready format and to include a setup checklist that you can follow in any email platform. The checklist has five steps:

1. Create the automation or flow
2. Set the enrollment trigger
3. Add each email with the specified delays
4. Configure branching and exit conditions
5. Set up tracking for the recommended metrics